**Diffs won't show up in Claude Code for VS Code. Quickest fix?**

*Claude made some edits and I wanted to review them, but all I see is "Diffs didn't load". A teammate had a similar thing about code colors.*

You have two options: click a diff to try again, or reload the VS Code window.

Your teammate's message was probably `Couldn't load the diff view or code colors`. Claude Code in VS Code gives that one the same remedy as `Diffs didn't load`, so either of you can click a diff to retry the load or reload the window. One reasonable approach is to click a diff first and reload the window if the message remains.